Someone adding a user-invoked slash command to a new Claude Code plugin has two places to put it. The recommended one is a skill at `skills/<name>/SKILL.md`, and the other is the `commands/` directory, a legacy format that is still acceptable as an alternative. Loading works the same way for both: "Both are loaded identically — the only difference is file layout." That guidance and quotation come from the `/plugin-dev:create-plugin` command in the plugin-dev toolkit of anthropics/claude-plugins-official.